An empty thinking block is a Claude API `thinking` block whose `thinking` field is `""`. Every value of the `display` setting, which governs what thinking text is shown, can yield one. What makes it valid is a signature, the encrypted full reasoning attached to the block. Text that a developer writes into the empty field is ignored by the API. The empty block that `display: "omitted"` produces shouldn't be mistaken for a `redacted_thinking` block, which is a separate type.